Printed instructions for creating and saving a token, shown while you connect a trusted self-hosted GitLab or Bitbucket Data Center server in the Claude Code CLI, belong in a second terminal. Once they're done and Claude has finished reviewing your change, enter the identical command again, for example `/ship https://git.example.com/team/app`. The other possibility is a dialog that requests the token directly, in which case you create one and paste it there. Both prompts come from the `/ship` pull request command, which sends the saved token to the server's web API.